Account tracking is an example task in Claude Cowork, Anthropic's product for delegating work to Claude. It reports account health using three colors: green, yellow, and red. Alongside the health rating, it gives this week's two moves. It is a separate example from account research, which produces a one-page brief on what changed at an account and where you fit.